"Roster" is the term in Claude Managed Agents (beta) for the list of agents that a coordinator may delegate to. In code it is `predefined_agents`, nested inside `subagents`, which is in turn nested inside the `multiagent` block given to `client.beta.agents.create`. This Python SDK example has a roster with one entry, the agent itself, and leaves dynamic workflows enabled:

```python
agent = client.beta.agents.create(
    name="Research assistant",
    model="claude-opus-5-6",
    system="When a request splits into independent sub-questions, delegate each to a copy of yourself. When a request needs dozens of sources read, start a workflow run.",
    multiagent={"type": "multiagent_20261001",
                "subagents": {"type": "enabled", "predefined_agents": [{"type": "self"}]},
                "workflows": {"type": "enabled"}},
)
```